**Support reply: "I listed the hosts, so why does Claude Managed Agents still return 400?"**

*Question.* My environment has `limited` networking and uses `packages`. I put the package registry in `allowed_hosts` and got a 400. My agent also declares two MCP servers, and I listed one of their domains. What am I missing?

*Answer.* You are running into two separate rules of `limited`, the policy that denies egress until you opt in.

The first concerns `packages`. Under `limited` networking it requires `allow_package_managers: true`, and the request fails with a 400 otherwise. A registry entry in `allowed_hosts` does not count as a substitute.

The second concerns MCP. Every session is created with an `environment_id`, which names the reusable container template that Anthropic runs, scales and orchestrates for you. If the agent declares MCP servers that this environment does not allow, session creation returns a 400, and the error names the blocked hosts. Here the host list *is* a valid route, but it has to contain each server's domain, and yours has one of two. You can add the second domain, or set `allow_mcp_servers: true`, which permits the agent's configured MCP endpoints without listing them.

This block clears both errors:

```json
{
  "networking": {
    "type": "limited",
    "allow_package_managers": true,
    "allow_mcp_servers": true,
    "allowed_hosts": ["api.example.com"]
  }
}
```

Replace `api.example.com` with any other host that your job calls, or drop `allowed_hosts` if there is none. All three opt-in fields are optional, but omitting a flag leaves it `false`. In your case `allow_package_managers` has to stay as long as you use `packages`, while `allow_mcp_servers` can go only after both MCP domains appear in `allowed_hosts`.